**Q: Indian courts already have online portals, so I assumed people could simply look up their own cases. Isn't access to case information a solved problem there?**

Not according to Anthropic's case study on Adalat AI, which describes a deep information access crisis for litigants, meaning the people who are parties to court cases. It says most court portals have non-intuitive navigation, multiple CAPTCHAs and content that is overwhelmingly in English. Together these make the portals effectively unusable for low-income or non-English-speaking communities. As a result, the case study says, families often have no idea what is happening in their own cases. Adalat AI, a legal-tech nonprofit, built a WhatsApp helpline on the Claude API that puts case information directly into litigants' hands.